**Q: Since we moved to unified Claude, I can't choose the model I used before, and my teammate can't add a local folder. Are both fixed in Claude's admin settings?**

Only the model problem is. For a Claude Enterprise employee who can't pick a previous model, the helpdesk checks **Efficient mode** and the organization's model allowlist, on the Models page or on the Models tab of the employee's role.

The folder problem is checked outside Organization settings. When someone can't add a local folder or an MCP server, the helpdesk looks at the device policy for the Claude desktop app, which lives in your organization's device management tool. In unified Claude, where chat and Cowork are combined, local folders stay available through the desktop app if the organization allows it.